**Done**, **On Track**, **At Risk**, **Blocked** and **Not Started** are the text status labels that Claude is told to use when it lays out a product roadmap. The output as a whole should be clear and easy to scan, with tables named as a good fit for roadmap items. These formatting rules are set by roadmap-update, a skill in Anthropic's product-management plugin.